An aquarium-supply store keeps one model setting shared by five deployments on Amazon Bedrock's `bedrock-runtime` endpoint. Each deployment prepends its own routing prefix: `global`, `us`, `eu`, `jp` or `au`. The developer needs a Sonnet or Haiku model that suits every one.

Prefix, period and base model ID together form the inference profile ID. Claude Sonnet 4.6 (`anthropic.claude-sonnet-4-6`), Claude Haiku 5.5 (`anthropic.claude-haiku-5-5`) and Claude Haiku 4.5 (`anthropic.claude-haiku-4-5-20251001-v1:0`) are all listed with the five prefixes. Claude Sonnet 5 (`anthropic.claude-sonnet-5`) misses by one: it has `global`, `us`, `eu` and `au`, and no `jp`.

Choosing Sonnet 4.6 or Haiku 4.5 affects the SDK. Models numbered 4.6 or lower don't support API version `2026-10-21` on Bedrock, so the Python install is `pip install -U "anthropic[bedrock]<2"`. AWS adds prefixes over a model's life, and its model cards can differ.